**One-time reminders and recurring jobs without filling in a form**

A single reminder that switches itself off after firing can come from a plain request such as "remind me at 3pm tomorrow to check the deploy." A repeating job can come from one like "set up a daily code review that runs every morning at 9am." Both requests create scheduled tasks in Claude Code Desktop, as an alternative to the **New scheduled task** dialog, when typed into any local Desktop session.